**Troubleshooting: `AskUserQuestion` during a `latency-optimize` run**

These entries cover an agent working through `/claude-api latency-optimize`, the Claude API skill's subcommand for reducing time per completed task. `AskUserQuestion` is the tool that puts decisions to the user as questions with selectable options.

**Symptom: the tool cannot be called.**
Likely cause: the session is headless, and headless runs may not provide `AskUserQuestion`.
Fix: fall back to one short question at a time. Where the user said not to wait, the agent names its assumption and continues. An assumption does not authorize spending: nothing billed runs without a yes, and a budget the user named covers only the runs that fit inside it.

**Symptom: a drafted question ends with a hand-written "Other" option.**
Cause: the agent tried to leave room for unlisted answers.
Fix: delete it. A free-text choice is added by the tool itself, which makes the manual one redundant. Keep two to four concrete options.

**Symptom: the user faces a string of separate prompts, or a paragraph with questions buried in it.**
Cause: decisions were raised one by one or written as prose although the tool was available.
Fix: gather them into a single `AskUserQuestion` call, made after the reply reports what was found, with the recommendation listed first in each question.

**Symptom: the user cares about both speed and the bill, but the results show only seconds.**
Cause: the cost column was dropped.
Fix: report dollars next to seconds in every table. If reducing spend is the real goal, the sibling workflow `cost-optimize` is the one built for it.